A Claude Code cloud session begins with a fresh clone of your repository, so the files committed to that repo are its starting point. Configuration that exists only on your laptop is not part of that clone. To make your own Claude Code configuration available in cloud sessions, commit it to the repo. Some committed settings still have conditions: for example, `allow` permission rules in `.claude/settings.json` don't apply in an Anthropic-hosted environment. Cloud sessions are available on Pro, Max, Ultra and Team plans, and to Enterprise users with a seat that includes Claude Code.